Writing a row to a database is a side effect, and you wouldn't want it to happen during a turn that ends in a schema mismatch. On models later than Claude 5.5, such a turn can stop with `schema_enforcement_failed`, and the beta Claude SDK tool runner usually skips its tool calls. One setting undermines that protection by letting a complete call run while the turn is still in progress. For tools like this one, keep that setting disabled: it is `run_tools_eagerly` in Python and `runToolsEagerly` in TypeScript.